An event-planning app computes seating charts for large banquets. Claude started the solver, then called the wait tool, and the app saved that response while leaving the call open. Now the organizer cancels.

These are async tools on the Claude Messages API. The solver call has a `"running"` result, and the wait call is held, meaning unanswered until a result arrives. Ending the solver call needs a `failed` result. Because the last response in `messages` has a `tool_use` block with no result, the same message must answer that block too. The recommended text for a wait call is `A result arrived.`

```json
[
  {
    "type": "tool_result",
    "tool_use_id": "toolu_02",
    "content": "A result arrived."
  },
  {
    "type": "tool_result",
    "tool_use_id": "toolu_01",
    "content": "Job 4: seating. This tool call was stopped before it finished. Its outcome is unknown.",
    "status": "failed"
  }
]
```

Stopping the solver remains the app's task.